**I'm building a monthly report of Claude activity per employee. Right now my plan is to loop over every day in the month and call the users endpoint thirty-odd times. Is there something less clunky?**

There is. On `GET /v1/organizations/analytics/users` (List User Activity, in the Claude API's beta organization analytics API, for Claude Enterprise organizations with a `read:analytics` key), sending `starting_date` switches on rollup mode. Instead of a single day, you get one row per entity aggregated over the whole range.

```
GET /v1/organizations/analytics/users?starting_date=2026-02-01&ending_date=2026-03-01
```

`starting_date` is a UTC date in YYYY-MM-DD format, it is inclusive, and it can't be earlier than 2026-01-01. A request uses either `date` or `starting_date`, never both, so remove `date` when you move to a range. The most recent days may still be revised by a few percent.